After last night's sync, an accounting manager wants to know what was really delivered to the company's ERP, its accounting system, rather than what had been planned. Two TRES Finance reports sound alike, and the tres-report-advisor catalog in the TRES Finance plugin for Claude Code separates them. ERP Pre-Sync is the preview before a sync. ERP Post-Sync, API type `POST_SYNC_JOURNAL` in the ERP Reports category, is the one for verifying what TRES actually sent.

She therefore exports ERP Post-Sync. It has a single raw_data tab of 8 columns, including TX Hash, Date, Debit/Credit Account, Amount, Sync Status, ERP Document Number and Error Message.